A `session.error` event, in a beta Bedrock API session on the Claude Platform that has an `s3_mount` or `s3_object` resource, reports certain setup failures. It reports a failed mount, a failed copy, or a `working_directory` that cannot be created. Those are not its only possible meanings, because `session.error` events can report other causes as well.